**The `api-conventions` example skill in Claude Code**

`api-conventions` is an example of a Claude Code skill built from reference content, meaning knowledge that Claude applies to the current work. Its `SKILL.md` sets only `name` and `description` in the YAML frontmatter, and its Markdown body lists three conventions for writing API endpoints: RESTful naming, consistent error formats and request validation.

```yaml
---
name: api-conventions
description: API design patterns for this codebase
---

When writing API endpoints:
- Use RESTful naming conventions
- Return consistent error formats
- Include request validation
```